Code that needs the ID of a member just removed from an organization through the Claude API will find the same string, for example `user_01WxYzAbCdEfGhJkMnPqRsTu`, in two response fields of the beta Remove User endpoint (`DELETE /v1/organizations/users/{user_id}`). The one to read is `user_id`. Switching to it changes no result, because the two values always match, and the other field, `id`, is deprecated.